Nothing has to be created in the admin console after Claude Tag joins a Slack channel. The channel is listed on its own under its workspace on the Channels tab, as a scope with a settings page, and typing the channel name or channel ID into the search field brings it up. To prepare a public channel ahead of time, while Claude Tag is not yet a member, search on that same tab and pick the channel from `Channels Claude isn't in`.